Converse on Amazon Bedrock (bedrock-runtime) cannot be used to leave a Claude tool call running and deliver its result later; InvokeModel is the only route there, and AWS GovCloud doesn't have the capability. The same capability is stable on Microsoft Foundry, on Claude Models on Google Cloud (Google managed as well as Anthropic managed), on Claude Platform on AWS, on Amazon Bedrock and on the Claude API, with a model list that varies by platform. Its name on the Messages API is async tools.